**Which file produces which protocol sections**

Twelve protocol sections are drafted across three instruction files: sections 1-6 by `references/02-protocol-foundation.md`, sections 7-8 by `references/03-protocol-intervention.md` and sections 9-12 by `references/04-protocol-operations.md`. Two files run before them, `references/00-initialize-intervention.md` and `references/01-research-protocols.md`, and one runs afterward, `references/05-concatenate-protocol.md`, which joins the sections. These six files correspond to Steps 0 through 5, executed in numerical order by the full workflow of the clinical-trial-protocol skill in Anthropic's anthropics/healthcare GitHub repository.